After a customer approves his fitness-coaching app in Zoom, Wen's code stores the temporary code it receives and trades it in later. Some sign-ups fail with "Invalid grant".

The token lifecycle guide in the OAuth skill of the partner-built Zoom plugin (Anthropic's knowledge-work-plugins repository) ties this to error 4733. The temporary value is an authorization code, which the app exchanges for an access token. The failure means 5 minutes passed or the code was already used, since codes are one-time use.

The fix is to exchange the code immediately in the callback and never cache it. In the guide's example, the `/callback` handler reads `code` from `req.query` and at once posts this body to `https://zoom.us/oauth/token`:

```javascript
{
  grant_type: 'authorization_code',
  code: code,
  redirect_uri: process.env.REDIRECT_URI
}
```

Customers whose code already failed must re-authorize.